**`request_uri`, code, and token lifetimes**

| Claude Platform OAuth (beta) item | Lifetime |
| --- | --- |
| `request_uri` from the pushed authorization request (PAR) endpoint | 10 minutes, single use |
| Authorization code | 5 minutes, single use |
| `access_token` | Up to 1 hour |
| `refresh_token` | Up to 1 year from the code exchange |

Refreshing doesn't extend the refresh token's lifetime. Whenever a response contains `expires_in` or `refresh_token_expires_in`, that field is the value for the app to read, ahead of the figures in this table.